Priya owns a 20-person design studio on a Claude Team plan. Halfway through getting Claude into the studio's Slack, she meets a screen asking for money, and a friend at another company says he never saw it.

That screen is the **Buy usage credits** step of setup for Claude Tag, which is Claude working in Slack channels. Channel work draws from the organization's usage balance, and this step tops it up. The setup page at `claude.ai/admin-settings/claude-tag` shows it only to organizations that meet three conditions: a Team or self-serve Enterprise plan, card payment in US dollars, and no usage credits.

Priya can type an amount and click **Buy now**, which charges the organization's saved payment method. She can also click **Skip**, provided she buys credits at `claude.ai/admin-settings/usage` before her designers begin tagging Claude.